A shipment-tracking chatbot receives one model reply asking for the status of three parcels. The developer's draft looks up each parcel and appends a separate user message per answer, planning to send three small messages in a row.

For tool use on the Claude API, the answers belong together. When a response contains several `tool_use` blocks (tool requests), all the results go back in one user message, with one `tool_result` block for each call. Every block names the call it answers through `tool_use_id`.

Using the Anthropic Python SDK, with `run_tool` as the bot's own lookup function:

```python
tool_results = [
    {
        "type": "tool_result",
        "tool_use_id": block.id,
        "content": json.dumps(run_tool(block.name, block.input)),
    }
    for block in response.content
    if block.type == "tool_use"
]
messages.append({"role": "assistant", "content": response.content})
messages.append({"role": "user", "content": tool_results})
```

Three parcel lookups produce three blocks inside a single user message.